After running `ant auth login` on a laptop, a Go developer can call Claude Managed Agents without passing any key in code. The same is true when `ANTHROPIC_API_KEY` or `ANTHROPIC_AUTH_TOKEN` is set in the environment. The Anthropic Go SDK picks up these credentials when its client constructor receives no arguments. Hardcoding a key is discouraged, and local work should rely on this default, written as `anthropic.NewClient()`.

```go
// Credentials come from the environment or an `ant auth login` profile.
client := anthropic.NewClient()
```